A developer building an assistant for a property-management office has maintenance-request events flowing in from a Model Context Protocol (MCP) server. She looks for the protocol setting that makes the agent respond to each one and can't find where that behavior is decided.

In MCP Events, the official extension in Beta for subscribing to upstream events, that decision belongs to the agent runtime, the software that runs the agent. The client SDK receives each event and hands it to the runtime, and the runtime decides how to react, for example by starting a new agent turn. The developer therefore puts the reaction logic in the runtime: it might start a new turn when a maintenance request arrives. Event payloads are untrusted data from external systems and can carry prompt injection, so they should be sanitized or sandboxed before they reach a model.